Claude became generally available on Amazon Bedrock according to an Anthropic announcement dated September 28, 2023. Amazon Bedrock is the fully managed service through which Amazon Web Services (AWS) customers get secure cloud access to foundation models and tools for building generative AI applications. Anthropic explained that general availability meant every AWS customer could now build with Claude, and said the step advanced its work in helping enterprises responsibly integrate transformative AI.